**`stop_reason` is `max_tokens`, last block is a partial `tool_use`. Python, Messages API, no strict tools. Fix?**

Retry the request with a bigger limit. The tool call was cut off before Claude completed it, and a higher `max_tokens` value is how you get the full call. Resend the same `messages` and `tools`:

```python
if response.stop_reason == "max_tokens" and response.content[-1].type == "tool_use":
    response = client.messages.create(
        model="claude-opus-5-6",
        max_tokens=4096,  # Increased limit
        messages=messages,
        tools=tools,
    )
```

This last-block check suits requests without strict tools only. With strict tools, the response can leave out the cut-off call, so retry with a higher limit after any `max_tokens` stop. Requests that enable Resumable Messages (beta) follow that feature's own steps for `max_tokens` instead of this pattern.